**Repo-committed symlinks and shell writes in Claude Code 2.1.287**

A shell write through a repo-committed symlink, meaning a symbolic link committed to the repository, is handled differently as of Claude Code 2.1.287. If the write lands on a sensitive file or outside the working tree, Claude Code names where it lands and waits for a person. This also holds on command lines that have a `~` target.